A Claude Team plan owner setting up single sign-on (SSO) with Microsoft Entra ID may wonder whether the word "enterprise" in the Entra admin center means that a Claude Enterprise plan is needed. It does not, because the label says nothing about the Claude plan. Microsoft files every integrated app under the same heading, and Claude is added there like any other: **Enterprise applications**.